**Side by side: one large request or several continuation requests**

A Python application that wants long text from `claude-opus-5-6` through the Claude Messages API can ask for a lot at once or piece an answer together. Both approaches depend on `stop_reason`, the field that explains why generation ended.

**One large request.** Input size does not have to be calculated first. If the response fills the model's context window, it stops with `model_context_window_exceeded`, which means Claude produced as many tokens as the window allowed for that input. The sample function `get_max_possible_tokens(client, prompt)` makes this call:

```python
response = client.beta.messages.create(
    model="claude-opus-5-6",
    messages=[{"role": "user", "content": prompt}],
    max_tokens=20000,
)
```

It then prints `response.usage.output_tokens` with one of three labels: context limit reached for `model_context_window_exceeded`, the requested amount reached for `max_tokens`, and natural completion for anything else. The figure 20000 keeps the call non-streaming, since the Python SDK requires streaming above about 21k.

**Several requests.** The sample `get_complete_response(client, prompt, max_attempts=3)` sends `max_tokens=4096` per call, adds each reply's text to `full_response`, and after a `max_tokens` stop rebuilds the conversation:

```python
messages = [
    {"role": "user", "content": prompt},
    {"role": "assistant", "content": full_response},
    {"role": "user", "content": "Please continue from where you left off."},
]
```

| | One large request | Continuation loop |
| --- | --- | --- |
| API calls | One | Up to `max_attempts` |
| On `max_tokens` | Reports it | Sends another request |
| On other stop reasons | Reports the case | Leaves the loop |
| Returns | Text of the reply | Text joined so far, even when attempts run out |

The continuation loop can lose text on requests that enable Resumable Messages (beta), which should resume the turn instead. Such requests also follow the Resumable Messages steps for `model_context_window_exceeded`.